It is five minutes before a construction project manager has to leave the site office for a supplier meeting across town. He has just asked for a long analysis of subcontractor invoices and fears that shutting his laptop will kill the job halfway.

It won't, under the unified Claude experience that Anthropic made generally available for Claude Enterprise on October 23, 2026. That experience merges Claude chat and Claude Cowork, and its agentic work, such as tasks that run code or handle files, runs in a cloud environment that Anthropic manages. Since the work runs in the cloud, it keeps going after he closes the laptop. He can pick it up later on the web, on desktop, or on mobile, which means he could check it from his phone after the meeting.